**The final re-run**

The final re-run is the last measuring stage of a measured latency-optimization search for a Claude API workload. It is a fresh full pass on the eval that includes each chosen result, up to two of the configurations tied with that result, and the baseline (the current setup). Where some tasks were set aside, the re-run uses those tasks. The report gives the numbers from this fresh pass.